A computational biologist runs the same data cleanup each week by chatting with Claude one instruction at a time. It helps, but progress halts the moment he leaves for a seminar.

"Learn to work agentically," a section of the Claude Academy course AI Fluency for Scientists (beta), names the cause: in a chat you direct every step, so the AI saves time only while you are there. Working agentically means handing over a whole workflow. The section shows how to do that and how to know whether the result can be trusted. He will finish with two things: a tested skill that does part of his work the way he would do it, and an agent that reports on his field every week.